**Permission rules versus `CLAUDE.md` instructions**

Permission rules, which allow, prompt for, or deny tool use, are enforced by Claude Code and not by the model. Instructions in your prompt or in `CLAUDE.md` shape what Claude tries to do, yet they leave the rules unchanged. Granting or revoking access takes one of these mechanisms: the `/permissions` command, the permission rules themselves, a permission mode, or a PreToolUse hook.